# Code review: upgrading to Anthropic TypeScript SDK 1.25.0

This pull request raises the Anthropic TypeScript SDK from 1.20.0 to 1.25.0. Four spots still assume older shapes.

**Plugin scan reason**

```ts
if (reason === 'credential-exposure') flagPlugin();
```

Here `reason` holds the plugins field `content_scan.reason`. Version 1.21.0 (2026-12-14) made it an enum and switched its values from kebab-case to snake_case. The old comparison stops matching and no error is raised. Please change it:

```ts
if (reason === 'credential_exposure') flagPlugin();
```

**Telemetry destination health**

```ts
const err = destination.delivery_health.last_error;
```

As of 1.22.0 (2026-12-16), `last_error`, `last_error_at` and `last_success_at` sit one level deeper:

```ts
const err = destination.delivery_health.traces.last_error;
```

When the destination is deleted, the API's response carries `telemetry_destination_id` instead of `id`, so the cleanup log needs the new name as well.

**MCP tool results**

The handler treats every item of `mcp_tool_result` content as text. Version 1.23.0 (2026-12-18) added images in MCP (Model Context Protocol) tool results, and in the beta types each item became either a text block or an image block. Branch on each item's type, and send `mcp-client-2026-11-21` in place of the earlier MCP beta header.

**Refusal details**

The refusal logger reads fields straight from the beta `stop_details`. In 1.25.0 (2026-12-22) that type became a union and gained `schema_enforcement_failed`. Add a type check so that refusal fields are read only from a refusal.